**How a debate practice artifact uses Claude's API**

A debate practice artifact, the interactive simulator that Claude builds for rehearsing arguments, relies on Claude's API for three jobs. It generates counterarguments in real time, it evaluates the user's responses, and it adapts the difficulty based on the user's performance. The first time the artifact uses Claude, the user sees a request and chooses whether to allow it.